An investor doing diligence on AI startups keeps asking the same question: what did the company build itself, and what does it get from the model provider? She wants a clear example of how the work can be divided.

Anthropic's case study on Attention, a sales automation company, draws the line plainly. Attention built the agent architecture, the orchestration logic that coordinates the agents' work, the integrations with CRMs (customer-record systems), and a routing system that connects across 200+ integrations. Claude serves as the reasoning engine within that architecture. In practice, Claude interprets a sales conversation and Attention's platform routes the result. Stewart White, Attention's VP of Growth, summarized the split this way: "Attention built a powerful AI sales platform, and Claude's reasoning capabilities are what make the intelligence layer exceptional."